Cached messages can be invalidated when a conversation with Claude Fable 5.2 switches levels by sending a different top-level `effort` value on the next request. That method is still the one to use where nothing better is available. To switch the effort level, which sets thinking, tool calls, time, and tokens, without losing the prompt cache, use the beta feature named per-message effort on a platform that offers it. Its header is `mid-conversation-output-config-2026-07-01`.